**Questions and answers: the Consensus connector and its tools**

*What is Consensus in the Claude marketplace?*
It is a connector whose job is to connect Claude to peer-reviewed scientific literature. Its marketplace entry carries the tagline "Explore scientific research."

*Which subjects does it cover?*
The marketplace listing says it can be used to find studies on scientific, medical, health, and social-science questions.

*How many tools does it give Claude?*
Eight. A tool is a named operation that the connector makes available to Claude. The listing gives them in this order:

```
search
create_thread
add_to_thread
get_thread
find_threads
get_full_text
get_references
get_citations
```

*Is there a pattern in the tool names?*
Four of the names refer to threads: `create_thread`, `add_to_thread`, `get_thread`, and `find_threads`. Three more refer to full text, references, and citations: `get_full_text`, `get_references`, and `get_citations`. The remaining tool, which comes first in the list, is `search`.

*What can a user learn about an individual paper?*
Consensus lets a user review details such as the authors, the journal, the year, the citation count, the abstract, and the DOI when available. DOI stands for digital object identifier, a persistent identifier for a publication. The words "when available" are the listing's own condition, so a user should not count on a complete set of details for every paper.

*How do these pieces relate in use?*
A person with a health question, for instance, can use Consensus to find studies on it, then check the journal, year, and abstract of the papers that were found.